**Diagnosing an ignored mid-task message on Claude Sonnet 5.5**

A user adds "use the staging config instead" while an agent is working, and Claude Sonnet 5.5 replies that a tool returned text pretending to be from them, then disregards it or requests confirmation. Look at where the harness put those words. The most frequent culprit is user text written inside a `tool_result` block, which should never be done. The other known culprit is delivery as a mid-conversation system message placed immediately after a tool result. Either position can make the message look like prompt injection.